After a routine update of the team's coding tool, platform engineer Fatima sees every request through the company's model proxy fail with a `401`. She has verified twice that the proxy has the credential it expects.

The proxy is an LLM gateway that Claude Code reaches through `ANTHROPIC_BASE_URL`, and the thing to check is tool search support. By default, Claude Code sends tool search fields with its requests: `defer_loading` tool fields and `tool_reference` blocks, together with the `anthropic-beta` header that enables them. Fatima should confirm that both the gateway and its upstream, the service it forwards to, accept these fields.

The version history can explain the timing. Before Claude Code v2.1.304, tool search was off behind a gateway unless someone turned it on with `ENABLE_TOOL_SEARCH`, so an update past that version may be the first time her gateway receives the fields.